**Multi-line input and stopping the agent in `ant beta:sessions connect`?**

*Enter fires my message before I finish writing it. Also, which key halts the agent?*

In the terminal view that the `ant` CLI opens on a Managed Agents session, Enter submits whatever you typed as a `user.message` event. For a line break inside the message, press Alt+Enter or Ctrl+J, then use Enter once the text is complete.

Esc is the key that interrupts the running agent, and it does so by sending a `user.interrupt` event to the session. Don't confuse it with Ctrl+C, which detaches your terminal and leaves the session running.